**Postmortem: a support tool could not show which services a user had once connected**

*System:* an internal support tool for a product built on Claude Managed Agents (beta). Each end user has a vault, which is the resource holding that user's third-party credentials.

**What happened.** A customer asked which Slack connections their account had used over the past year. The tool displayed one credential. The customer remembered three.

**Finding 1: the list call hid a retired record.** One of the two missing credentials had been archived. Managed Agents leaves archived records out of vault lists and credential lists unless the caller asks for them. The tool never asked. Adding `include_archived=true` to the request surfaced that credential.

**Finding 2: the other record no longer existed.** An older cleanup job had deleted the third credential instead of archiving it. Delete is a hard delete, and the platform does not retain the record, so no list parameter could bring it back.

**Finding 3: the tool read only one page.** This did not affect the customer's case, but it would have affected larger accounts. Lists of vaults and of credentials are paginated, with the newest entries first. A tool that stops after the opening page therefore loses the oldest entries, which are the ones a history question tends to be about.

**Changes made.**

1. History views now send `include_archived=true`, while views of active connections keep the default.
2. The tool follows pagination through to the last page.
3. The cleanup job archives rather than deletes wherever the team wants an audit trail, and uses delete only for records nobody needs to see again.